An R&D coordinator who is not a lawyer finishes reviewing a new valve design with Claude. She wants to know where the write-up is saved and what her options are now.

The `invention-intake` skill in Anthropic's ip-legal plugin (anthropics/claude-for-legal) writes an invention screen memo. The memo goes to the matter folder if a matter is active, and otherwise to the practice outputs folder. A work-product header is applied according to the user's role.

The skill closes with a decision tree of five routes: a prior-art search, inventor follow-up, specialist review, a decline with a thank-you, or the trade-secret route. Because the coordinator's role is non-lawyer, the close also includes the skill's non-lawyer gate, which is added only for that role. The memo records a first-pass screen and is not a patentability opinion.